A tooling developer is writing a small in-house wrapper that turns off machine sign-in rules for Claude. He has to decide which request options to expose and what type the function returns.

The Claude API's beta Archive Federation Rule endpoint, `POST /v1/organizations/federation_rules/{federation_rule_id}/archive`, lists two optional headers. `anthropic-version` is a string, for example `2026-10-21`. `anthropic-beta` is an array of `AnthropicBeta` values. His wrapper can treat both as optional arguments. Authentication is separate and required: an OAuth access token with the `org:admin` scope, since Admin API keys are not accepted.

On success, the endpoint answers with HTTP 200 and a `BetaFederationRule` object, which describes the federation rule, an authorization rule binding an external OIDC identity to Anthropic. The wrapper can return that object so that callers can read fields such as `id` and `archived_at`.